The falsifier for a prompt-cleanup round names, ahead of time, the result that ends prompt work in a cost-reduction search for a Claude-powered app. It is registered before the round and reads along these lines: "if the cleaned prompt does not come in under a named cost bar, the prompt lever is exhausted here, say so". With it in place, a round that wins nothing closes the prompt lever as a recorded finding and does not invite further edits.